**Where an MCP access token goes**

Placing an access token in a URL's query string is forbidden for Model Context Protocol (MCP) clients, and authorizing only the first request is not enough either. Under the 2026-07-28 MCP authorization specification for HTTP-based transports, each HTTP request from client to server has to carry authorization. The rules come from OAuth 2.1 Section 5 ("Resource Requests"), which MCP clients are required to follow. The mandated location is the Authorization request header field of OAuth 2.1 Section 5.1.1, written as `Authorization: Bearer <access-token>`.